**How params and forks handle earlier `cache_control` markers**

`cache_control` marks a prompt caching breakpoint, and a request that uses Claude API message threads (beta) accepts at most 4 blocks with it. When the SDK helper is created from `thread.params`, every message goes out in its original form, old breakpoints and all, and counting them is the developer's job. A fork made with `thread.fork()` behaves otherwise on its first turn. There the helper omits the breakpoints of earlier turns, while your newest messages, `system`, `tools` and the top-level `cache_control` are sent as given.